The notebook best practices in the Claude Cookbooks contributing guide cover focus and testing, among other topics. On focus, each notebook should teach one concept, give clear explanations and comments, and include expected outputs as markdown cells. On testing, authors should ensure that a notebook runs from top to bottom without errors, uses minimal tokens for example API calls and includes error handling.